A weather-data dashboard went down when its agent ran a download command that used up all the storage. The developer has deleted an unneeded session volume and wonders how to restore service without a repeat.

In self-hosted Claude Managed Agents on Docker Compose, PostgreSQL can stop when Docker's disk fills. Once space is free and the terminal is set up for Compose commands, go to the Compose directory, restart the database and start the stack:

```bash
docker compose restart postgres
docker compose up -d
```

The command that filled the disk can run again. The developer should therefore interrupt the session that ran the download immediately. After that, the next task is to free more disk space by removing the volumes of sessions that are archived or past the idle limit.